**`AUTHRET_JWTTOKENWRONG` (code 3): causes and fixes**

`AUTHRET_JWTTOKENWRONG`, code 3 in Zoom Windows SDK authentication, signals an invalid JWT (JSON Web Token). The Zoom plugin's Windows authentication guide names four causes: the token has expired (typically after 24-48 hours), the wrong SDK Key/Secret was used to generate it, it was generated for a different app, or it is malformed. Its fixes are to generate a fresh JWT from the Zoom Marketplace, verify that the SDK credentials match, and check that the token starts with "eyJ" and has two dots.